**What status codes does the Zoom plugin's sample Express webhook handler send back?**

It sends 401 or 200. The Express example in the partner-built Zoom plugin, part of Anthropic's knowledge-work-plugins repository, reads its secret from the `ZOOM_WEBHOOK_SECRET` environment variable. It passes that secret to `verifyWebhookSignature`, a helper that compares an HMAC-SHA256 signature with the `x-zm-signature` header. A failed check returns 401 with the text "Unauthorized". Otherwise the handler switches on the body's `event` field and responds 200 with "OK". Here it is, trimmed to one case:

```javascript
app.post('/zoom/webhook', (req, res) => {
  const WEBHOOK_SECRET = process.env.ZOOM_WEBHOOK_SECRET;

  if (!verifyWebhookSignature(req, WEBHOOK_SECRET)) {
    return res.status(401).send('Unauthorized');
  }

  const { event, payload } = req.body;

  switch (event) {
    case 'meeting.started':
      console.log(`Meeting started: ${payload.object.topic}`);
      break;
  }

  res.status(200).send('OK');
});
```